**Q: We run a parent organization with several child organizations on Claude Enterprise. I made a group discoverable in one child org, but it's still hidden in another. Aren't groups shared across them?**

The groups are shared, but their visibility isn't. Groups, their membership, and SCIM sync are all handled at the parent organization level and carry over to the child organizations. Visibility settings, which decide who can discover a group, share resources with it, or see its members, are configured separately in each organization. A change made by an admin in one organization has no effect on any other. To make the group discoverable in the second child organization, its visibility has to be set there too.